A data consultant needs an agent to clean up one client's archive a single time, and a colleague needs one that reacts whenever a new ticket arrives. Both expect the build to end with a timetable and are surprised when it does not. They are using the `launch-your-agent` skill, a four-phase Claude Code skill for building on Claude Managed Agents. Its CLAUDE.md makes a scheduled deployment, which runs an agent on a cron schedule with a timezone, the Phase 4 finale only when the use case is actually recurring. The instruction is direct: "don't schedule one-off or event-driven agents just to have a finale". The archive job is one-off and the ticket agent is event-driven, so neither gets a schedule. An agent with a job that truly repeats would end Phase 4 with one.